**Q: Can I stop the law-student setup halfway and finish tomorrow? How does it store that?**

Yes. The `cold-start-interview` skill in Anthropic's claude-for-legal `law-student` plugin supports pause and resume. Say "pause", "stop" or "let me come back to this", and the skill has Claude write a partial configuration to `~/.claude/plugins/config/claude-for-legal/law-student/CLAUDE.md` with this comment at the top:

```
<!-- SETUP PAUSED AT: [section name] — run /law-student:cold-start-interview to resume -->
```

Unanswered fields get `[PENDING]` markers, which are distinct from `[PLACEHOLDER]`. When you run `/law-student:cold-start-interview` again and it finds the paused config, Claude is told to welcome you back, name where you paused, and ask whether to pick up there or start over. Questions you already answered should not be asked again.